**Decision guide: does Shop by Razorpay fit the task?**

Three questions help a reader judge whether Shop by Razorpay, a listing on the Claude marketplace, matches a shopping need.

**Are the merchants in India?** Razorpay's stated aim for the listing is to enable agentic commerce across a diverse set of merchants in India, from product discovery through to payments. Shopping with Indian merchants is the case it is presented for.

**Does the task involve many brands or store platforms?** By Razorpay's account, a single integration opens up shopping across thousands of Indian D2C brands, D2C being short for direct-to-consumer. Razorpay names Shopify and Fynd as platforms whose stores are covered and adds that stores on other commerce platforms are included too.

**Do the tools cover the needed steps?** Shop by Razorpay comes with 14 tools. In alphabetical order they are `add_to_cart`, `apply_offer`, `clear_cart`, `complete_checkout`, `create_checkout`, `get_address`, `get_offers`, `get_order_status`, `get_product_details`, `remove_from_cart`, `remove_offer`, `search_products`, `update_cart_item` and `view_cart`. Comparing the intended steps against these names shows whether each one, such as searching, applying an offer or checking an order, has a matching tool.

When the answers line up, the way to add Shop by Razorpay is the "Add to Claude" link on its marketplace page.